When a user has a financial model template covering the Income Statement, Balance Sheet and Cash Flow Statement and asks Claude to fill it out, the Model Builder plugin has a skill for that request. Completing and populating templates of this three-part kind is the job of `3-statement-model`, which the Claude marketplace lists among the skills that Model Builder includes.